**Questions and answers: staying in control of Claude Code computer use**

Computer use lets Claude operate Mac apps from an interactive Claude Code CLI session on macOS 14 or later. It is offered on Pro, Max and Ultra, and as a public beta on Team and Enterprise, where an Owner must turn it on and v2.1.336 or later is needed.

**Does it run in a sandbox like the sandboxed Bash tool?**
No. The actions happen on your actual desktop, in the apps you approve. Claude checks each action and flags on-screen content that may be prompt injection, but you are dealing with a different trust boundary.

**Must I configure the protections?**
The built-in guardrails work with no setup. Apps need approval in the current session, and those granting shell, filesystem or system settings access carry a sentinel warning before you approve. The terminal is kept out of screenshots, `Esc` in the terminal stops Claude, and a lock file limits control of the machine to one session.

**What if `Esc` doesn't stop Claude?**
Press `Ctrl+C` in the terminal. Note that `Esc` in an approved app is an additional way to stop only when Claude has full control of the screen.

**Why does my second session say "Computer use is in use by another Claude session"?**
A different Claude Code session holds the lock and keeps it until it exits. Exit that session to free it.

**The session with the lock crashed. Am I stuck?**
No. Once Claude detects that the crashed process is no longer running, the lock is released automatically.